**Q: I gave the `oss-review` skill in Anthropic's ip-legal plugin my license list, and it wants to know how we deploy. That matters almost as much as the licenses themselves, doesn't it?**

Yes. The skill calls the deployment model the single most important input after the license list, because the same library carries different obligations depending on how the software is delivered. It distinguishes four models: a SaaS or hosted service, where users access the software over a network and nothing ships to them; a distributed binary, such as a desktop app, mobile app, on-prem server or CLI tool; internal only, with no distribution outside the company; and embedded or firmware.

Claude is told to flag the deployment model in the output memo, since one dependency list reviewed against "SaaS" and against "distributed binary" yields different obligations.